**`betas:` on `client.models` (Claude Ruby SDK)**

`betas:` used to set the `anthropic-beta` header on `client.models.retrieve` and `client.models.list` in the Ruby SDK. In the release for Claude API version `2026-10-21`, those methods no longer take the keyword. Passing it anyway raises nothing, yet the header is not set. Move such calls to `client.beta.models`.

```ruby
# Before
page = client.models.list(betas: [beta])

# After
page = client.beta.models.list(betas: [beta])
```